**Q: We'd like to use our own login system. Where does the Agent SDK hosting cookbook's Kubernetes gateway learn which token belongs to whom, and can we replace that?**

You can replace it. In the Kubernetes tier of the Claude Agent SDK hosting cookbook (anthropics/claude-cookbooks), the tenant map, which links each bearer token to the tenant it identifies, is a static string held in the `gateway-tenants` secret. Its format is:

```
token:tenant,token:tenant
```

The gateway's `authenticate()` function in `gateway/main.py` is a stub. Swap it for your identity provider (IdP), and the gateway derives the tenant from a real credential instead of from that static map.